**Q: After running the tools in an MCP sampling loop, I'd like to tack a little text note like "now summarize" next to the results in the same message. Content can be an array, so that's fine, isn't it?**

Not in that message. Content can be an array, but MCP version `2026-07-28` adds a rule for replies to `stopReason: "toolUse"`, the stop reason meaning the model wants to use tools. The server MUST ensure that the user message contains only tool results, with no other content types. A `text`, `image` or `audio` block beside them breaks the rule.

```json
{
  "role": "user",
  "content": [
    {
      "type": "tool_result",
      "toolUseId": "call_abc123",
      "content": [{ "type": "text", "text": "Weather in Paris: 18°C, partly cloudy" }]
    }
  ]
}
```

The text here is nested inside the `tool_result` block. Sampling is deprecated as of `2026-07-28`.